**Q: What determines how much value a sales org actually gets from Claude?**

Anthropic's answer, given in its September 15, 2026 article "Building an AI-native revenue organization," is that it depends on what the organization has built around Claude. Two things are named. The first is which systems Claude can read and write. The second is whether Claude has the access and controls to take on more complex work. For context, the same article says sellers gather account information before calls from several systems, including the CRM (customer relationship management system), email, call recordings and Slack. Connectors, along with IT and security, appear among the setup decisions that Anthropic's accompanying guide says to make before a pilot.